"Still working on it…" stays on screen for ten minutes in a genealogy app, whose agent on Claude Managed Agents assembles family-history reports. The developer had assumed that after a declined step the agent would carry on with the rest of the report, so the progress indicator keeps spinning while the app waits for more output.

That assumption is wrong. When a refusal happens in Claude Managed Agents, the turn that was running is over, and the session becomes idle. The app should stop waiting on that turn and update the screen.

The signal arrives as a `session.status_idle` event. On receiving it, the app checks whether `stop_reason.type` or `stop_details.type` is `refusal`; a match on just one of the two is enough. It can then replace the spinner with a message saying that the report wasn't finished.